**Q: I've been a maintainer on the Model Context Protocol project for a while and have ideas for changing how it's governed. Can I put forward an amendment myself?**

Under SEP-2085 (created 2025-12-05), only if you are a Lead Maintainer. That proposal on governance succession and amendment considered opening amendment proposals to any maintainer, but did not adopt the idea because it could lead to governance instability. Restricting the right to Lead Maintainers was meant to balance stability against the project's ability to evolve. A proposed amendment still needs approval from a two-thirds majority of all Core Maintainers before it takes effect. SEP-2085 is Final and describes the design as accepted, so it won't show changes made afterward.